**Rollback in self-hosted Claude Managed Agents**

Rollback returns a deployment to the release that it ran before an upgrade. The upgrade to 0.20.0 includes a migration, a database schema change with no undo, so a rollback might depend on restoring a database backup. Such a restore discards all data written since the backup was taken. Three things from the previous release are retained in case they are needed: its archive, its images and its settings.